**Pinning inference geography in Claude Managed Agents**

An agent that touches regulated data has to answer one question before it ships: where do its model requests run? Claude Managed Agents (beta) answers it on the agent definition with the field `model.inference_geo`. The field pins the geography that serves the agent's model requests. A proxy or a runbook could hold the same answer, but the guarantee would then sit outside the system that enforces it. On the agent, the constraint travels with the definition and is checked against the workspace's residency policy.

An agent is either pinned or unpinned. When `inference_geo` is omitted, each model request resolves to the workspace's `default_inference_geo` at the moment that request is served. A later change to that default therefore reaches sessions that are already running. When `inference_geo` is set, the geography is fixed on the agent.

Validation of a pin happens at three points: when the agent is saved, when a session is created from it, and on every turn that the session serves. Enforcement is strict, and nothing is grandfathered. Suppose a workspace admin narrows `allowed_inference_geos`, the workspace's list of permitted geographies, so that it no longer includes the agent's geo. New sessions from that agent are rejected, and a session that is already running refuses its next turn. Workspaces rely on this strictness for residency, so the check applies even to a policy change made in the middle of a session.

The scope of the field is narrow. It determines where an agent's tokens are processed. It has no bearing on what the agent can read or where its data is stored. Storage geography belongs to `workspace_geo`, a separate workspace setting that is immutable. A compliance review is answered by the two settings together.